A small research consultancy wants to search long PDFs with Claude answering the questions. Their developer, Kwame, has the language model working in LlamaIndex but hasn't settled on an embedding model or where to declare the chunk size.

The Claude Cookbook's LlamaIndex ReAct agent tutorial (March 2024) pairs Claude Opus 5.5 with the Hugging Face model `BAAI/bge-base-en-v1.5` and registers everything on LlamaIndex's `Settings` object in Python:

```python
from llama_index.embeddings.huggingface import HuggingFaceEmbedding
from llama_index.llms.anthropic import Anthropic
from llama_index.core import Settings

llm = Anthropic(model="claude-opus-5-5")
embed_model = HuggingFaceEmbedding(model_name="BAAI/bge-base-en-v1.5")

Settings.llm = llm
Settings.embed_model = embed_model
Settings.chunk_size = 512
```

Kwame gets three decisions in one place: Claude as the language model, the Hugging Face model for embeddings, and a chunk size of 512. The tutorial sets these before building any index.